The Claude Academy lesson "Discernment for user experience", part of the "AI Fluency for Builders" course, sets three learning goals. By the end, a builder should be able to apply hierarchy, user flows, accessibility and feedback patterns when specifying what AI should build. The second goal is to critique AI-generated designs using feedback specific enough to act on. The third is to make intentional tradeoff decisions between speed, polish and user needs.